**Q: Can I describe an MCP resource template so clients understand what it returns, or is it just the URI pattern?**

A resource template in the Model Context Protocol (MCP) is a parameterized URI, and it can carry more than the pattern. It can include metadata such as a title, a description and the expected MIME type, which makes the template discoverable and self-documenting. A weather server might define one like this:

```json
{
  "uriTemplate": "weather://forecast/{city}/{date}",
  "name": "weather-forecast",
  "title": "Weather Forecast",
  "description": "Get weather forecast for any city and date",
  "mimeType": "application/json"
}
```

`uriTemplate` holds the pattern with its `city` and `date` parameters, `title` and `description` explain what it offers, and `mimeType` states that the forecasts are expected as JSON.